`flatten_asm`, the ASM-to-table function in the instrument-data-to-allotrope skill's flattening guide (bio-research plugin, anthropics/knowledge-work-plugins), derives its lookup keys from the `technique` argument. It reads the aggregate document under `f"{technique}-aggregate-document"` and then loops over the list under `f"{technique}-document"` inside it. Both reads use `.get()` with an empty default, a dict for the first and a list for the second, so a missing key yields nothing to iterate over:

```python
agg_key = f"{technique}-aggregate-document"
agg_doc = asm_dict.get(agg_key, {})

doc_key = f"{technique}-document"
for doc in agg_doc.get(doc_key, []):
    meas_agg = doc.get("measurement-aggregate-document", {})
```